**A conversation about Mythos, Fable and Microsoft Foundry**

Two engineers are planning an evaluation of a browser agent written with the TypeScript SDK's browser toolset. The browser and computer use SDK toolsets, which let Claude drive a browser or a desktop, are in beta through the Messages API.

**Priya:** I want to compare Claude Mythos 5.2 with Claude Fable 5.2, and our account is on Microsoft Foundry.

**Tomás:** Hosted where? Foundry on Anthropic hosting supports the same 14 models as the Claude API. On Azure hosting there are seven: Claude Opus 5.5, 5 and 4.8, Claude Sonnet 5.6, 5.5 and 5, and Claude Haiku 5.5.

**Priya:** We're on Azure. So neither family is there?

**Tomás:** Right. No Mythos model is listed for it. For Fable, Azure-hosted Foundry is the only platform without Claude Fable 5.1 and Claude Fable 5, and it lacks Claude Fable 5.2 too.

**Priya:** Could we run the comparison on Amazon Bedrock?

**Tomás:** Only with earlier versions. Bedrock has Claude Mythos 5.1 and 5 and Claude Fable 5.1 and 5, but neither 5.2 model. Claude Platform on AWS doesn't solve it either, since it lists Fable 5.2 but no Mythos.

**Priya:** Where do both 5.2 models appear together?

**Tomás:** On the platforms with the full list: the Claude API, Claude Models on Google Cloud (Anthropic managed or Google managed), and Anthropic-hosted Foundry. They support Claude Fable 5.2, 5.1 and 5, Claude Mythos 5.2, 5.1 and 5, Claude Opus 5.6, 5.5, 5 and 4.8, Claude Sonnet 5.6, 5.5 and 5, and Claude Haiku 5.5.